The still-open assistant turn is where the Claude API places client `tool_result` blocks sent after a mixed turn, meaning one where Claude called an Anthropic-run server tool and a developer-run client tool together. The API then executes the server tool it had deferred and lets Claude continue. For a server tool that Claude called directly, the next response leads with the result block answering the earlier `server_tool_use` `id`, followed by newly generated content and a fresh `stop_reason`.